The parts of openshell-policy, the anthropics/claude-quickstarts reference for Claude Managed Agents in NVIDIA OpenShell sandboxes, divide along its two phases: Discover (learning what an agent needs) and Run (holding it to the agreed policy). The core serves both and consists of the signed ceiling, the prover client, `prepare`, `verify-sandbox`, `check`, the hook, the ledger, the collector and the kill switch. `grow`, `promote`, `shrink`, the breaker and the Claude reviewer serve Discover.